Years ago someone added the current time to the top of a homebrewing advisor's system prompt, and no feature has ever used it. The app also has a plugin whose tools land inline on the second request of a session. Now on Claude Fable 5.2, the developer is sketching an elaborate mechanism to keep both behaviors.

No such mechanism is called for. Under preserved thinking, each `thinking` block's `signature` records the top-level `system` prompt, the set of `tools` and all earlier messages, and the Claude API requires a match when the transcript returns. A fresh timestamp or an altered tool list counts as an edit to history, and it invalidates the reasoning that follows.

Both edits are accidental, since nobody chose them and the product does not rely on them. Accidental edits are removed outright. Append-only replacements are for deliberate edits, such as a compaction the product depends on.